**The ic-memo skill**

`ic-memo` is one of the skills in the Valuation Reviewer plugin, listed in the Claude marketplace on claude.com. It drafts a structured investment committee (IC) memo for private equity (PE) deal approval. The skill draws on three kinds of input: due diligence findings, financial analysis and deal terms. It synthesizes them into what the plugin's listing calls "a professional IC-ready document."